**Q: My Claude Code dashboard artifact has tabs. Can I send someone straight to one tab?**

Yes. When an artifact (the live claude.ai page Claude Code publishes) has several views, such as tabs or sections, you can link directly to any one of them. Ask Claude to produce the links:

```text
Give me a link to each tab of the deploy failures dashboard.
```

Each link you get back is the artifact's own link with an anchor added to the end, for example `#overview`. A new artifact starts private, so share it using the **Share** control in the page header before you send the links out.